Reviewing his own configuration, the builder of a vineyard harvest planner assumes that naming a weather agent and a labor-scheduling agent means the lead can use nobody else. That assumption is wrong for Claude Managed Agents (beta, header `managed-agents-2026-04-01`).

With the `multiagent_20261001` type, `subagents.predefined_agents` adds options without removing any. Two other routes stay open by default. The lead can delegate to inline agents, unsaved helpers that it defines as it hands out work. It can also use dynamic workflows, programs that run many agents in the background for large jobs.

Each route is closed separately. This stops inline delegation:

```python
"subagents": {
    "type": "enabled",
    "inline_agents": {"type": "disabled"},
    "predefined_agents": [weather_agent.id, labor_agent.id],
}
```

Workflows remain enabled after that change. They are their own setting in the `multiagent` block and stay on until he turns them off. On Amazon Bedrock, this type is not available.